Lusha, the B2B database and sales intelligence platform offered as a plugin in the Claude marketplace, makes a compliance statement in its listing. The listing says that Lusha is "Backed by GDPR, CCPA, SOC 2 Type II, and ISO 27701 compliance." These four items are the listing's own claim about the platform that supplies the plugin's contact and company data.